Orderful, an EDI platform that connects companies with their trading partners, uses Claude Tag for self-serve analytics that spans both conversational analytics and full data builds. According to Anthropic's November 2026 Claude Tag guide for startups, anyone at Orderful can go from a question in Slack to a dashboard merged to production. The guide names the key as a semantic layer that encodes agreed definitions and metrics, so that every answer and every build uses the same definitions.